Claude for PowerPoint activity is not included in Enterprise audit logs. Audit logs and the Compliance API are separate features, and the add-in is treated differently in each. For Enterprise organizations with the Compliance API enabled, Claude for PowerPoint sessions are included in the Compliance API. That coverage requires no additional setup, and the same Compliance Access Keys apply.